`ignore_changes`, placed in a Terraform resource's `lifecycle` block, keeps changes made to a Claude Tag setting in claude.ai or Slack, which the next apply would otherwise revert. On a Claude Tag channel or workspace resource (beta, Claude Enterprise organizations only), this preserves outside edits to the instructions:

```hcl
lifecycle {
  ignore_changes = [settings.instructions]
}
```

It has no effect on the first apply, which still clears a setting that you leave out.